The marketplace-considerations reference of the command-development skill, in the plugin-dev plugin of anthropics/claude-plugins-official, suggests a release schedule for Claude Code slash commands distributed through marketplaces. Patches are bug-fix releases, minors add backward-compatible features and majors carry breaking changes, and each kind gets its own cadence:

```markdown
Release schedule:
- Patches: As needed
- Minors: Monthly
- Majors: Annually or as needed
```